Over a few months, Tobias, a freelance web developer, has added a number of extensions to Claude Code. He keeps a text note of which ones he has switched on, and the note is badly out of date.

He can retire it. Claude Code 2.1.163 (June 4, 2026) added the `/plugin list` command, which lists the installed plugins. It accepts two filters, `--enabled` and `--disabled`, so he can narrow the output to the plugins that are on or to those that are off:

```
/plugin list
/plugin list --enabled
/plugin list --disabled
```

The first line shows everything that is installed. The second shows only the enabled plugins, and the third shows only the disabled ones, which is where Tobias looks for a plugin he remembers installing but no longer sees at work.